**UpdateVault and UpdateCredential in Claude Managed Agents**

UpdateVault and UpdateCredential modify existing resources in Claude Managed Agents (beta). UpdateVault changes a vault, the store of credentials that Anthropic manages for the developer. UpdateCredential changes a credential, one secret inside a vault. Both use the `POST` method against the resource's own path.

```
POST /v1/vaults/{vault_id}                               UpdateVault
POST /v1/vaults/{vault_id}/credentials/{credential_id}   UpdateCredential
```

Python and TypeScript callers use `client.beta.vaults.update` and `client.beta.vaults.credentials.update`.